A git credential helper or hook that used to pick up Claude Code's sign-in tokens or API keys, and then stopped finding them, may be running under one of Claude Code's internal git commands. On November 12, 2026, most of those tokens and keys were withheld from most of the git commands that Claude Code starts for itself, and from its own ripgrep as well. The change shipped in Claude Code 2.1.323.